Slack's audit log records a self-join by the Claude app for Claude Tag as an action of the Claude app, with no inviter shown. Claude adds itself to a channel, using its `channels:join` scope, when a member selects **Add to channel** or **Approve and post**, when a member picks a channel in a suggestion message, or when an auto-join pattern (a channel-name rule set by a Claude organization Owner) matches. The log shows neither the member's selection nor the matched pattern. Outside these paths, Claude does not join channels on its own.